**What can Claude Tag actually do with our CI? Only look at logs, or re-run failures too?**

It depends on the level at which the GitHub repository is granted. In a channel, where Claude acts as the Claude GitHub App, a **Read and write** grant lets it do the following with GitHub Actions:

- Read workflow runs, jobs, logs, and artifacts, which is how it follows a pull request's CI and reports the outcome
- Re-run a whole run or only its failed jobs
- Cancel a run that's in progress
- Dispatch a `workflow_dispatch` workflow
- Delete runs, logs, or artifacts
- Enable or disable a workflow

With a **Read-only** grant, Claude can read workflow runs but can't change them. Even with write access, it can't approve held runs or send `repository_dispatch` events.